For two years, wedding planner Yuki has used another company's AI assistant, and it has come to remember her style and her usual vendors. She is moving to Claude and hopes to bring everything along, both the old chats and what the assistant remembers about her.

Only one of those can move. At this time, conversation history from another AI provider cannot be imported into Claude, so her past chats will not come over. Memory is different. The memory import feature lets users transfer memory from other AI providers into Claude, and it is available to Free, Pro, Max, and Ultra users. If Yuki is on one of those four plans, she can use it to carry over what the other assistant remembered. The Claude Help Center article "Import and export your memory from Claude" has more information.